**As I understand it, spend caps in Managed Agents only exist on the session create call. Are deployments left out?**

Deployments are covered too. Claude Managed Agents (beta) accepts a budget, a hard spend ceiling measured at public list rates, in two places. You can pass it when you create a single session, or you can give it to a deployment.

A deployment takes the same budget and applies it to each session that it starts. With an `amount` of `"300"`, which is $3 because amounts are in US cents, every session the deployment launches gets a $3 cap. Any such session pauses and goes idle when its list cost reaches the cap.